**Q: How many answer buttons should I budget for when Claude asks a multiple-choice question through the Claude Agent SDK? And what text goes with each one?**

Plan for two to four. Each question in the input of `AskUserQuestion` (Claude's tool for clarifying questions) has an `options` array of 2-4 choices. Every choice includes a `label` and a `description`:

```json
"options": [
  { "label": "Summary", "description": "Brief overview" },
  { "label": "Detailed", "description": "Full explanation" }
]
```

In TypeScript, an option may also have a `preview` field for a visual mockup. It is optional: Claude generates previews only when `toolConfig.askUserQuestion.previewFormat` is set, and even then omits them where a visual comparison wouldn't help, so check for `undefined` before rendering.